An endpoint that echoes request headers can hand a secret straight to an agent's sandbox in Claude Managed Agents (beta). Anthropic's proxy adds the real credential after the request leaves the sandbox, the service repeats it in the reply, and that reply arrives with no redaction. This is the leak path that remains even for credentials kept in a vault, the Anthropic-managed credential store. The defense is host selection: permit only hosts that you trust.